A museum's volunteer-and-staff app, written in Python, needs a confirmation screen after a curator is asked to join the museum's Claude Enterprise organization. The developer wants to know what to call and which values she can display.

The Python SDK exposes the Admin API's invite creation like this:

```python
client = anthropic.Anthropic()

invite = client.organization.invites.create(
    email="newhire@example.com",
    role="managed",
    rbac_group_ids=["rbac_group_01UvWxYzAbCdEfGhIjKlMn"],
)
```

The result has this shape:

```json
{
  "type": "invite",
  "id": "invite_01QrStUvWxYzAbCdEfGhIj",
  "email": "newhire@example.com",
  "role": "managed",
  "invited_at": "2026-07-06T16:20:11Z",
  "expires_at": "2026-07-27T16:20:11Z",
  "accepted_at": null,
  "status": "pending",
  "rbac_group_ids": ["rbac_group_01UvWxYzAbCdEfGhIjKlMn"]
}
```

The `id` starts with `invite_`. A new invite has `status` of `pending` and a null `accepted_at`, while `rbac_group_ids` lists the groups assigned on acceptance. The screen can show `email`, `role` and `expires_at`. This call needs an Enterprise Admin API key with both `write:members` and `write:rbac_groups`.